For a driving-school lesson planner, a developer wants a plain ranking of Claude models as coding agents, all told to work equally hard, because earlier comparisons he saw mixed different settings.

Fixing effort, the Claude Platform setting that trades cost for intelligence, at `high` gives that view. On Anthropic's internal agentic-coding benchmark of 370 repository tasks, each model working alone at `high` scored:

- Claude Fable 5.2: 93.5%
- Claude Opus 5.5: 88.4%
- Claude Fable 5.1, released version: 85.7% (317 of 370 tasks, October 7, 2026)
- Claude Sonnet 5.5: 77.8%

Only the Claude Opus 5.5 result had five attempts per task; the other three had one. `high` is also above Claude Opus 5.5's default of `medium`, so he must set it explicitly to reproduce that row. The list shows accuracy only, and his choice should also weigh cost per completed task.